**When a server should cut off a listener**

Fatima builds the server behind her company's ticket alerts. An employee has just lost access to a project, and an old alert type is being retired next month. She needs to know what happens to agents still listening.

Both cases end the subscription under the Model Context Protocol (MCP) Events extension (SEP-3415, created 2026-10-05, status Final). A server ends a subscription when access is revoked for the principal (the authorized identity, the same one used for tools), or when the event type is removed or changed incompatibly.

The termination signal carries the same nested `error` shape in all three delivery modes: poll, push and webhook. For the employee who lost access, the `error` value looks like this:

```json
{"code":-32024,"message":"Forbidden","data":{"reason":"Access revoked"}}
```

Fatima can therefore build one error object and send it by whichever transport the subscription's mode uses.